**Q: I'm planning our rollout calendar for Anthropic's On-Call Kit. What happens at the two-week mark of the trial period?**

A: A mandatory review happens, and graduation is not automatic. In the On-Call Kit (anthropics/oncall-kit), the alert-watch routine, the standing task that has Claude watch your alert channels, begins in shadow: diagnoses go to a review channel while humans handle incidents as before. It stays in shadow until the evidence clears the bar. Reaching two weeks forces the team to review that evidence, but the date alone does not promote the routine. Paging is a separate matter, with its own go/no-go decision that comes after that.